**Q: Anything with a long lead time that I should kick off now, ahead of our Enterprise Frontier Safeguards setup on AWS?**

Check your resource control policies (RCPs) first. Enterprise Frontier Safeguards (EFS, in beta) on Claude Platform on AWS has Anthropic reading and writing your storage bucket. If your AWS organization uses RCPs to block outside accounts, you need an exception for Anthropic's AWS account, and you should ask for it early in planning. The other decision to settle before setup begins is where the bucket lives: pick its cloud account and its region. For Amazon S3, choose from the supported AWS regions; Anthropic recommends `us-east-1`.